`client.Beta.Sessions.New` can set up, in one Go SDK call, a Claude Managed Agents session that mounts a GitHub repository and uses the GitHub MCP server. The call passes an existing agent's ID, the environment ID, `VaultIDs`, `AsyncTools` with its `OfEnabled` variant, and `Resources`. The vault, a store of credentials, holds the GitHub MCP credential. The repository entry carries a separate `AuthorizationToken` of its own.

```go
session, err := client.Beta.Sessions.New(ctx, anthropic.BetaSessionNewParams{
    Agent:         anthropic.BetaSessionNewParamsAgentUnion{OfString: anthropic.String(agent.ID)},
    EnvironmentID: environment.ID,
    VaultIDs:      []string{vault.ID},
    AsyncTools: anthropic.BetaManagedAgentsSessionAsyncToolsParamsUnion{
        OfEnabled: &anthropic.BetaManagedAgentsSessionAsyncToolsEnabledParams{},
    },
    Resources: []anthropic.BetaSessionNewParamsResourceUnion{
        {
            OfGitHubRepository: &anthropic.BetaManagedAgentsGitHubRepositoryResourceParams{
                URL:                "https://github.com/org/repo",
                MountPath:          anthropic.String("/workspace/repo"),
                AuthorizationToken: "ghp_your_github_token",
            },
        },
    },
})
```